**Q: I'm running the MCP Inspector TUI over SSH on a remote box, with the browser on my laptop. I approve the login, and the TUI never finishes connecting. What's missing?**

The OAuth callback port needs to be forwarded. The MCP Inspector TUI completes authorization when the browser's redirect reaches its loopback listener, which defaults to `http://127.0.0.1:6276/oauth/callback`. That listener runs on the remote host, while your browser runs on a different machine, so the redirect has no path to it.

Forward the callback port (6276 unless you changed it with `--callback-url` or `MCP_OAUTH_CALLBACK_URL`) so that the redirect from your browser arrives at the TUI's listener. Once it lands there, the connection finishes without another press of `c`.